**Why an agent still reaches a server you tried to remove**

After a session update fails with `400` on self-hosted Claude Managed Agents 0.20.0, the agent may still be able to use the MCP (Model Context Protocol) server you meant to take away. Look at what the update contained. Removal now takes two changes, and an update missing either one is rejected with the access intact. Send a single update that deletes both the MCP server and that server's toolset.